**File work on Monday, conversation on Tuesday**

Picture a chat where Claude creates a file on Monday (UTC) and on Tuesday runs no Bash command and touches no files. Monday has a session, starting at the file creation and ending with the day, while Tuesday has none. A successful file edit or Bash command would also have started one. Previously, a chat that had moved into a Cowork cloud session (Claude's code-running sandbox), sometimes because of certain file uploads, kept counting as a session on later days. This per-day rule is what the Claude Enterprise Analytics API introduced for Chat and Cowork unified on November 20, 2026.